**Rust and Ruby shop here. Does preinstalling into a Claude Managed Agents sandbox only cover Python and Node?**

Both of your languages are covered. A cloud environment in Claude Managed Agents (beta) has a `packages` field that maps a package manager to a list of packages, for instance `{"pip": ["pandas", "numpy", "scikit-learn"], "npm": ["express"]}`. Everything listed is installed before the agent uses the sandbox.

Six keys are supported, and the managers run in alphabetical order:

1. `apt`: system packages through apt-get
2. `cargo`: Rust
3. `gem`: Ruby
4. `go`: Go modules
5. `npm`: Node.js
6. `pip`: Python

You would use `cargo` and `gem`. With `limited` networking, also set `allow_package_managers` to `true` in `networking`, or the API rejects the request with a 400 error.